A new engineer at a freight brokerage is supposed to maintain the tool that reads carriers' emails and extracts pickup times with Claude. He can't get into the company's Google Cloud account, his teammates can't work out why, and he is about to write to Anthropic because the tool runs on Claude.

His team calls Claude through Claude Models on Google Cloud (Anthropic managed), the Claude API that Anthropic runs and that customers reach through their own Google Cloud project. In this offering Google Cloud handles access and billing, so questions about the Google Cloud account, access, or billing belong with Google Cloud Support. He should open his request at cloud.google.com/support. The brokerage's finance lead would use the same address for a question about charges. Anthropic Support covers a different area: Claude itself, including models, API errors, and rate limits.